No two enabled webhook endpoints in an organization may share a URL, so a request that would produce such a pair is refused. A request is also refused if it overlaps with another one that is changing the organization's endpoints, and retrying is the remedy for that overlap. Claude API organization webhooks (beta), managed through the Admin API at `/v1/organizations/webhooks`, report both situations with the same status code, `409`.